**Success criteria for initiating-coverage Task 3**

The initiating-coverage skill in anthropics/financial-services lists eleven success criteria for Task 3 (Valuation Analysis). Among them, the analysis should arrive at a defensible price target and provide a clear buy/hold/sell recommendation. It should identify 3-5 key catalysts and 3-5 key risks, and it should be auditable and transparent. The repository states that its outputs are draft analyst work product for review by a qualified professional and are not investment advice.